After Claude Code refuses an attempt that used a refresh token from the environment, the user needs to resolve the printed refusal and then supply a fresh token. The new value goes in the environment variable `CLAUDE_CODE_OAUTH_REFRESH_TOKEN`. Claude Code marks this case by printing, beneath the refusal, the line `The refresh token in CLAUDE_CODE_OAUTH_REFRESH_TOKEN was used for this attempt`.